**Which Managed Agents webhook types should skip the follow-up GET? I want a hard-coded list.**

Skip it for deletions. Claude Managed Agents webhooks (beta) carry just an event `type` and `id`, so handlers normally fetch the object afterwards. Once a resource has been deleted, nothing remains to fetch, and the event itself is the final word. A Python list covering sessions, agents, environments, deployments, vaults, vault credentials and memory stores looks like this:

```python
NO_FETCH_EVENTS = {
    "agent.deleted",
    "session.deleted",
    "environment.deleted",
    "deployment.deleted",
    "vault.deleted",
    "vault_credential.deleted",
    "memory_store.deleted",
}
```

When an incoming event's type is in that set, update your own records from the ID in the event and stop there.